A Zoom webhook subscription needs a `notification_endpoint_url` that is HTTPS and publicly accessible, so a handler running on a developer's own machine has to be exposed while it is being built. For that local development case, the webhooks subscriptions reference in the Zoom plugin for Claude (Anthropic's `knowledge-work-plugins` repository) points to ngrok, with the sample command shown here.

```bash
ngrok http 3000
```